The FactSet retrieval prompt in Claude Academy's portfolio performance review workflow asks Claude for a set list of data on each holding. It requests total returns for 1-month, 3-month, YTD (year-to-date) and 1-year periods, current price and 52-week high/low, latest quarterly revenue and earnings with year-over-year growth rates, forward P/E (price-to-earnings) ratios, consensus analyst ratings, and any recent earnings surprises. Together these cover performance metrics, valuation multiples, fundamental growth indicators and forward-looking analyst sentiment. The integration must be enabled, and provider data may require a separate subscription or API key.